Dara maintains a web shop and got tired of approving Git commands one by one. She wrote a single permission rule meant to cover anything she does against her main branch:

```
Bash(git * main)
```

After updating Claude Code, she saw a warning about that rule at startup. The warning came from Claude Code 2.1.246 (August 25, 2026), which began flagging Bash allow rules that place a wildcard before the subcommand. A subcommand is the word after `git` that says what the command does. The `*` in Dara's rule sits ahead of that word, so the rule also matches options inserted before the subcommand, which is wider than it looks. When Claude Code shows this startup warning, Dara should reread the flagged Bash allow rule with those extra matches in mind and decide whether the wildcard belongs in that position.